**How big is the Zoom Phone API, roughly? I'm trying to get a sense of the surface before I scope a project.**

By the count in the Phone reference of the Zoom plugin for Claude (anthropics/knowledge-work-plugins repository), the Zoom Phone API has 354 endpoint operations across 213 path templates, grouped into 47 tags. Operations outnumber paths because one path template can accept several HTTP methods. For instance, `/phone/alert_settings/{alertSettingId}` is a single template that carries three operations: GET, PATCH and DELETE. Tags are the named groups that the endpoints are sorted into, such as Alerts, Audio Library and Call Queues. The reference mirrors the official Zoom API Hub OpenAPI document for Phone.